**Do I get to look over the study plan before it's saved, and does it map out every single day until the exam? I'm wary of rigid calendars.**

You review it first, and only part of it is fixed by day. Before saving, the study-plan skill in Anthropic's claude-for-legal Law Student plugin tells Claude to summarize the plan in prose rather than raw YAML and to ask you: "Does this feel right? Too ambitious? Too light? Missing a subject?" Claude is to adjust to your answer and only then write the file. The first two weeks are scheduled day by day. Time beyond that is allocated by week, and the daily schedule is filled in as you complete sessions, so the plan adapts to your actual progress.